**The internal-investigation skill and "missed needles"**

The internal-investigation skill in Anthropic's claude-for-legal employment-legal plugin describes its post-batch document report as the answer to "what about missed needles," the worry that review overlooked something significant. It gives three grounds: the pull criteria are documented, the surface ratio is visible, and the attorney can review the full document log at any time. The skill adds that in Q&A mode, "I have not seen any document on [topic] in the [N] documents reviewed" carries meaning only because every document reviewed is logged.